**Which credentials work for managing Claude organization webhook endpoints?**

Organization webhooks, the Claude API beta (header `webhooks-2026-10-07`) that sends organization events to your URL, accept any one of these credentials:

- An Admin API key.
- An access token with the `org:admin` scope.
- A personal or service account key scoped to the organization.

They aren't equivalent. An Admin API key can make every endpoint management request. An `org:admin` token scoped to a workspace other than your organization's default workspace can't make any of them, so check the token's workspace scope before you use it. For any other `org:admin` token, and for personal and service account keys, the account's organization role decides which requests are allowed.